**Walkthrough: swapping databases on an Argo CD cluster with two environments**

Suppose that a self-hosted Claude Managed Agents installation on Kubernetes is managed by Argo CD and has two environments, in namespaces `cma` and `cma-batch` (an example name). Its database is called `agents`, and the backup is loaded into `agents_restored`.

The operator begins in Argo CD by switching off automated sync. Left on, it could revert the changes below and bring stopped components back up. It stays off until the whole deployment runs again and Argo CD's source matches what was deployed.

Each environment then gets the same three commands, which stop the dispatcher (the sandbox manager) and end the sandbox pods:

```bash
for ns in cma cma-batch; do
  kubectl -n "$ns" scale deployment cma-dispatcher --replicas=0
  kubectl -n "$ns" wait --for=delete pod -l anthropic.com/role=dispatcher \
    --field-selector=status.phase=Running --timeout=2m
  kubectl -n "$ns" delete pod -l anthropic.com/role=sandbox
done
```

Servers come next. The variable `$server` holds the server Deployment's name:

```bash
kubectl -n cma-server scale deployment/$server --replicas=0
kubectl -n cma-server wait --for=delete pod -l anthropic.com/role=server --timeout=90s
```

Logged in to the `postgres` database as a database administrator, the operator issues the renames:

```sql
ALTER DATABASE agents RENAME TO agents_upgraded;
ALTER DATABASE agents_restored RENAME TO agents;
```

In this run, the first statement fails because `agents` is in use, and the second fails too. A look at `pg_stat_activity` shows connections held by a connection pooler. The operator closes them and reruns both failed statements.